A help page for a furniture-assembly assistant will describe how the product works, and its author wants the data-handling line to be accurate. The assistant calls `/v1/messages`, looks up a part number, reasons about the result and then fetches the right diagram text.

That reasoning between tool calls is interleaved thinking on Claude Platform. It has two data-handling statuses. For HIPAA readiness, it is eligible. For zero data retention, it is also eligible, with a condition: restrictions apply to Covered Models.

The author can therefore write that the feature qualifies for both, provided the Covered Models caveat stays attached to the zero data retention part. A bare "eligible for zero data retention" would drop that condition, so the author should check whether the assistant's model is a Covered Model. The endpoint to which these statuses apply is `/v1/messages`.